A general counsel recorded the regulations that apply to her company a good while ago. She worries that something passed since then could slip through an AI review unnoticed.

The aia-generation skill in the AI Governance plugin of Anthropic's claude-for-legal repository names this as a failure mode. The regulatory footprint, the list of regimes captured during the plugin's cold-start interview, may have been set before a regime that now matters existed or took effect. If re-deriving the applicable regimes for a use case surfaces one that is not in the footprint, the skill tells Claude to do three things: flag it in the recommendation section of the AI impact assessment, cite the authority for it, and recommend updating the footprint. Claude also researches that regime's risk classification alongside the regimes already listed in the footprint.